**Which server checks the grant, and which checks the token**

Checks on issuer, signature, `typ` and replay of a grant all run at the authorization server before it issues a token. They apply to the workload authorization grant, the JWT that Anthropic signs so that an agent in Claude Managed Agents can obtain access under its own identity (beta). The MCP server deals with the result of that exchange, an access token. Its task is ordinary access token validation, done exactly as for tokens that other clients present.